Wei's approval tool stores several identifiers per row, some starting with `mcpsrv_`, some with `rsln_` and some with `mcpd_`. He is unsure which one goes in the URL when he approves what members asked for.

Approve Connector Request in the Claude Admin API takes the `mcpd_` one. Its path parameter, `directory_connector_id`, is the ID of the connector's listing in the connector directory. The same value appears as `directory_connector.id` on Connector Requests, which gather members' requests for a listing, and on Connector Request Blocks, which stop members from asking for it. Wei can copy it from either object.

```http
POST /v1/organizations/connector_requests/mcpd_.../approve
anthropic-beta: ce-connectors-2026-09-16
```

This beta Connectors API is limited to Claude Enterprise organizations; Claude Platform (Claude Console) organizations and those with HIPAA readiness enabled are excluded.